At Yuki's retailer, staff sign in to Claude Desktop through Google Cloud, and remote jobs left running on closed laptops fail after about an hour. She searches the app's settings for a way to extend the sign-in.

For single sign-on or another in-app sign-in, only the identity provider or cloud provider that issues the token can lengthen its lifetime. With Workforce Identity sign-in, the token lasts for the workforce pool's session duration in Google Cloud, 1 hour by default, so that is where Yuki makes the change for SSH remote sessions.

Claude Desktop gets a new token when the old one is about to expire or has been refused. A longer lifetime makes it less likely that a turn (Claude's work until it finishes responding) starts on a nearly expired token, but doesn't rule it out. It also goes against the advice to prefer short-lived tokens.